**Case study: lowering the model tier in a Go batch of ticket summaries**

A support team runs a Go job that summarizes tickets through the Claude API Go SDK. The job was written with `Model: "claude-opus-5-6"`, the id of Claude Opus 5.6, which is the recommended default for Go code when no other model has been requested. The team lead now asks for a cheaper tier.

One engineer proposes browsing the SDK's typed `anthropic.ModelClaude*` constants and taking a Sonnet or Haiku entry from there. The proposal has a flaw. Those constants lag model launches, and the release pinned in the project may contain them only for previous-generation models. Picking from that list could move the job to an older generation without anyone having decided so. That a constant exists says nothing in favor of the model it names.

The team starts from the requirement instead. A cheaper tier should come from the current generation, which gives two candidates, `"claude-sonnet-5-6"` and `"claude-haiku-5-5"`. Trying either one is a single-line edit:

```go
params := anthropic.MessageNewParams{
    Model:     "claude-haiku-5-5", // or "claude-sonnet-5-6"
    MaxTokens: 16000,
    Messages: []anthropic.MessageParam{
        anthropic.NewUserMessage(anthropic.NewTextBlock(ticketText)),
    },
}
```

Here `ticketText` is the job's own string variable. The pinned SDK version can stay where it is, since a plain string id works for every Claude model on every version of the Go SDK.

The engineer still likes constants and asks whether the job could switch to one later. The team agrees on a condition: someone first reads the Go SDK release notes and confirms that the release in use has a constant for that current model, because it may not.